Pausing one second and resending may not clear a Compliance API 429, even though the response asked for exactly that wait. For two budgets the stated second is a floor, and a repeated 429 is the signal to switch to exponential backoff. The budgets that send `retry-after` with the value `1` are the delete budget, which applies to projects and their files in the new projects experience, and the second request budget on the remote (cloud-run) session endpoints.